Upgrading from Claude Haiku 5.5 to Claude Sonnet 5.6 raises the price per token and changes which Messages API requests succeed. On Claude Sonnet 5.6, thinking can't be disabled. Forced tool use, where tool choice is set to `any` or `tool`, returns an error; `auto` and `none` are the accepted values. Edits to earlier turns also return errors, so when thinking blocks are sent back, everything before them must remain unchanged. These three are the biggest changes for code that starts from `claude-haiku-5-5`.